A developer building a support bot for a furniture retailer wants to start a conversation with one call that carries the model name, the system prompt and the tools. Claude Managed Agents splits that work in two. An agent is a persisted configuration, and a session is one run that references it. A session requires the ID of an agent that already exists, so creating the agent always comes first.

The furniture bot's `model`, `system`, `tools`, `mcp_servers` and `skills` are top-level fields on `POST /v1/agents` (`agents.create()` in the SDKs). They are not top-level fields of `sessions.create()`. Once the agent exists, the developer calls `POST /v1/sessions` and passes the agent's ID:

```json
{"agent": "agent_abc123"}
```

That fragment shows only the `agent` field. The string shorthand uses the latest version of the agent.